**Three projects, three feature sets**

The Anthropic Rust SDK (the `anthropic` crate, in beta) puts several capabilities behind Cargo features, which are optional components that each project selects. Three projects at one company show how the choices differ.

The first is an invoice extractor that runs on Amazon Bedrock. It enables `bedrock`, a single feature that serves two modules under `anthropic::platforms`: `bedrock_mantle` for `bedrock-mantle` and `bedrock` for `bedrock-runtime`. The extractor uses structured outputs and already defines its invoice as a Rust type, so it also enables `schemars`, which derives a JSON schema from such a type.

```bash
cargo add anthropic --features bedrock
cargo add anthropic --features schemars
```

A name that is easy to confuse with `bedrock` is `aws`, which supplies the client for a different platform, Claude Platform on AWS. In the same way, Claude Models on Google Cloud has `vertex` for the Google managed offering and `google-cloud` for the Anthropic managed one.

The second project is a chat backend on Microsoft Foundry, so its platform feature is `foundry`. Its engineers follow requests in OpenTelemetry traces and add `opentelemetry-0_33`. The backend registers a tracer provider, and the SDK sends that provider a span per request.

```bash
cargo add anthropic --features foundry
cargo add anthropic --features opentelemetry-0_33
```

The third is an internal command-line tool that works with the Admin API, which the `admin` feature adds to the SDK. Its maintainers prefer the TLS library of the operating system, and `native-tls` substitutes that library for rustls.

```bash
cargo add anthropic --features admin
cargo add anthropic --features native-tls
```